A colleague told Anneke, a translator at an agency on a Claude Team plan, that he had sent her his terminology plugin. She looked in her inbox for an attachment and found none.

With plugin sharing, no file needs to be sent. The plugin appears in the Shared with you section of her Plugins tab in Customize, grayed out until she enables it. Because he shared it with specific people, it shows his name as the owner, and sharing also created a link that opens the plugin for anyone it's shared with.

On Enterprise plans, a plugin shared with a group lands in the same Shared with you section for every member, likewise grayed out. Anneke receives her colleague's current version of the plugin, and he can stop sharing it at any time.